**Claude Code before v2.1.319: unavailable deferred tools**

Claude Code versions before v2.1.319 handled an unavailable deferred tool differently from later ones. A deferred call is a tool call that a `PreToolUse` hook paused with `"defer"`. If you resumed with a prompt while that call's tool was unavailable, Claude Code answered the prompt without the tool's result and dropped the call. On those versions, send a new prompt once the tool is available. From v2.1.319, the prompt doesn't reach Claude while the call is pending, unless you drop the call explicitly.